**Launch checklist: async tools on the Claude API, with bedrock-runtime as a second target**

This checklist suits an agent that marks slow custom tool calls as running through async tools on the Messages API, ships first on the Claude API, and then goes to Amazon Bedrock (bedrock-runtime).

- [ ] **The model is on the Claude API list.** Fourteen qualify: Claude Fable 5.2, 5.1 and 5; Claude Mythos 5.2, 5.1 and 5; Claude Opus 5.6, 5.5, 5 and 4.8; Claude Sonnet 5.6, 5.5 and 5; and Claude Haiku 5.5. Microsoft Foundry (hosted on Anthropic) and both Claude Models on Google Cloud offerings, Anthropic managed and Google managed, share that list, which is the longest.
- [ ] **Code confirms support up front.** The feature covers select models only. On the Claude API, the Models API exposes `capabilities.async_tools.supported` for a model, and you can read it before any request goes out.
- [ ] **The model survives the second target.** Amazon Bedrock (bedrock-runtime) lists 13 of those 14, and Claude Mythos 5 is the one it omits. Claude Mythos 5.2 and 5.1 remain, along with the Claude Fable, Claude Opus, Claude Sonnet and Claude Haiku versions named above.
- [ ] **The bedrock-runtime client calls InvokeModel.** Async tools aren't offered through Converse or in AWS GovCloud.
- [ ] **The team knows whether conversations use a message thread.** With no thread, async tools contribute no storage. A thread isn't eligible for zero data retention (ZDR), and its retention reaches the whole conversation, including calls that haven't finished.
- [ ] **Internal notes record two statuses separately.** For ZDR, async tools are eligible, apart from message threads and with restrictions for Covered Models. For HIPAA, they aren't eligible, whatever the ZDR status is.